**Q: My books are in QuickBooks and my sales team lives in HubSpot. Which fields does lead-finder actually use from each when it profiles customers? And what if I only have a spreadsheet?**

The first step of the Ideal Customer Profile method in the lead-finder skill, part of Anthropic's Small Business plugin, is to pull every customer with revenue attached. From QuickBooks it takes customer name, total revenue, first invoice date and average days to pay. From HubSpot it takes industry, size, source and deal cycle length. If you upload a CSV instead, it works with whatever columns exist in that file. The Ideal Customer Profile is the description of the best customers that the skill derives from this data about people who already pay.